Longer agent runs consume more tokens, and offsetting that growth was the aim when Anthropic's Applied AI team helped a customer optimize prompt caching. The outcome separated cached content into three tiers: an hour-long cache for instructions shared globally, then shorter windows for workspace context and for context specific to each user. The customer was Dust, a platform on which company teams build and run AI agents.